Repeating yourself is sometimes required when answering several browser calls from one turn. If Claude calls `switch_tab` and then `list_tabs` through the browser use tool (`browser_toolset_20260801`) on the Claude API and both succeed, both results carry the tab report, although the second describes the same state as the first. The same applies to successful `new_tab` and `close_tab` results. For any change in the batch, such as a new title or an opened tab, the report belongs on the result of the call during which it happened. In each case the report is a `browser_state` block.